**Built-in browser in Claude Desktop loads pages, but Claude can't work with them. Firewall issue?**

It could be. After `builtinBrowserEnabled` (since version 2.2553.0) is turned on for a third-party (3P) deployment, Claude Desktop checks the addresses of public sites that open or are framed in the browser against Anthropic's site safety list on `releases.claude.com`. If a check fails, users can still browse, but Claude's page tools stay off for that site, which matches what you describe.

Allow `releases.claude.com` through your firewall. In an Admin Console organization, the check is signed in and made on the host that serves the configuration.